**Single-machine setup, no cloud bucket. How do I get self-hosted Claude Managed Agents to store Files API uploads in a folder, and can I name a folder that I haven't made yet?**

Create the folder first, because the path must be that of an existing directory. Then set two keys in the server's settings file:

- `files.store.backend` to `directory`
- `files.store.directory.path` (`CMA_FILES__STORE__DIRECTORY__PATH`) to the folder's path

Neither key has a default, and the path setting applies to the `directory` backend only. This backend is for servers on one host, which matches your setup, and unlike the cloud backends it doesn't need `store.backend: postgres`. If your servers later spread across several hosts, the other backends are `azure`, `gcs`, and `s3`, all of which require Postgres.